Re-saving didn't work. An engineer at a drone manufacturer rewrote his Instructions for Claude in claude.ai so that an internal setup checklist would tick its "personalized" box, and the box stayed empty.

The checklist calls the Compliance API's user preferences endpoint, `GET /v1/compliance/organizations/{org_uuid}/user_preferences` (beta, Claude Enterprise only). For some members, such as those who chose to start fresh in a domain claim, the endpoint withholds both `conversation_preferences` and `cowork_global_instructions`. It treats them as having no instructions even after they save new ones. By default they are left out of the response, and with `include_unset=true` they appear with `null` for both values.

Nothing in the response separates withheld from never set. A missing member or a `null` is therefore no proof that instructions are absent. The checklist should tick the box when text is present and show "unknown" otherwise.